A Claude user who wants to search the scientific data held on Synapse, or look up metadata about it, can add a plugin built for those two jobs. That plugin is named Synapse.org, and its entry in the Claude marketplace is found at claude.com/marketplace/plugins/synapse-org, where it can be added to Claude.